# Before and after: rewriting loose prompt lines for Claude Opus 4.8

Each pair below replaces a loose instruction with wording that tells Claude Opus 4.8 exactly what to do.

**Color and layout**

Before: "Make it clean and minimal."

Claude Opus 4.8 has a persistent default design style, and generic wording like this, or "don't use cream," tends to trade it for another fixed palette without adding variety. Exact values do the job. Anthropic's example brief for a supplement-brand landing page includes these lines:

```text
Use 4px corner radius consistently across cards, buttons, inputs, and media frames.

Color palette should stay within this range:
#E9ECEC, #C9D2D4, #8C9A9E, #44545B, #11171B.
```

That brief also names Alumni Sans SC for sub texts, gives `transition: all 160ms ease out` for button hover changes, and orders the page as hero, benefit grid, ingredients and CTA.

**Delegation in a coding agent**

Before: "Use subagents as needed."

A subagent is a helper agent that receives part of the work. A fuller policy covers both the case against delegating and the case for it:

```text
Do not spawn a subagent for work you can complete directly in a single response (e.g. refactoring a function you can already see).

Spawn multiple subagents in the same turn when fanning out across items or reading multiple files.
```

**Voice**

Before: "Be nice."

The baseline prose of Claude Opus 4.8 leans direct and opinionated, with few emoji and minimal validation-forward phrasing, which is wording that opens by affirming the user. Where the product voice is warmer or more conversational, describe the behavior:

```text
Use a warm, collaborative tone. Acknowledge the user's framing before answering.
```